An architectural, actionable first answer comes before depth when Claude follows the Zoom plugin's instructions for a new integration request. Deeper Zoom references are to be brought in only where they directly help the decision or implementation currently at hand. The plugin is partner-built and published in the GitHub repository anthropics/knowledge-work-plugins, and these two instructions close the list of operating rules in its default entry skill, `start`.